Cataloguing a university's donated archive takes hundreds of tool calls, and the agent doing it fills Claude's context window well before the last box. The developer has been restarting it by hand with pasted notes.

Compaction at a token threshold suits this job. With the SDK tool runner (beta) on the Claude API, the API summarizes the conversation when it hits a threshold that you can set. The runner then sends that summary back on its later requests, so the task continues beyond the context window. Two things are required. First, the runner's `context_management` request parameter needs this entry in its `edits` array:

```json
{"edits": [{"type": "compact_20260112"}]}
```

Second, the runner must be created with the `compact-2026-01-12` beta, which it doesn't add for you. A runner set up this way can't also compact on demand.